An application that used the Python-only code execution tool with an earlier Haiku model has a version to change before it runs on Claude Haiku 5.5. The Python-only version has this identifier:

```text
code_execution_20250522
```

It predates the versions that Claude Haiku 5.5 accepts. When moving Claude API code from Claude Haiku 3.5 or Claude Haiku 3, swap it for a version in the accepted range, which begins at `code_execution_20250825` and includes the versions after it.